A parser for the start of a workflow run (a program the agent wrote, executed by the server) in Claude Managed Agents (beta) has seven top-level fields to read: `type`, an `id` like `sevt_...`, a `workflow_run_id` like `wrun_...`, `name`, `description`, `phases` and `processed_at`. Every entry in `phases` has an `id` like `wrph_...`, a `name` and a `description`. Allow for a null in that last field, as in this entry:

```json
{ "id": "wrph_01Kd3b7c9", "name": "Reconcile the findings", "description": null }
```

The event with this shape is the first one a run emits, `workflow_run.created`.